Reacting to audio status changes in a Zoom Windows Meeting SDK app means writing a C++ listener class and overriding a callback such as this one:

```cpp
void onUserAudioStatusChange(IList<IUserAudioStatus*>* lstAudioStatusChange) override;
```

Overriding that single method is not enough, since every pure virtual method of the base interface has to be implemented. For audio the base interface is `IMeetingAudioCtrlEvent`. The Zoom plugin in Anthropic's knowledge-work-plugins repository treats this as the second step (observer pattern) of its 3-step pattern and says such interfaces are named `I[Feature]Event` or `I[Feature]CtrlEvent`.